A furniture retailer checks its sofa configurator with an agent on `claude-sonnet-5-5`. Choosing a fabric expands a panel and pushes everything below it down, so clicks aimed at remembered pixel positions hit the wrong option. A tiny "add cushions" checkbox is missed most often.

The browser use tool (`browser_toolset_20260801`) offers element references for this. `read_page` or `find` tags each element, for example `[ref_6]`, and Claude sends the tag back as the click's target:

```json
{ "target": { "type": "ref", "ref": "ref_6" } }
```

The application's executor then acts on the node behind the tag. Reflows and layout shifts make coordinates fragile, but a reference survives them, and it reaches controls that a pointer struggles to click. References are the preferred style where the page has a usable accessibility tree. Each one stays valid until its tab navigates or the DOM changes materially.